**`permissionPromptToolName` server and `MCP_TIMEOUT`**

The Model Context Protocol (MCP) server that provides the tool named in `permissionPromptToolName` gets its own first-turn wait in the Claude Agent SDK. The first turn of the session waits for it up to the `MCP_TIMEOUT` value, which is 30 seconds by default. One exception applies: if that server is an HTTP or SSE server with a cached tool list, the first turn doesn't wait and starts with the cached tools.